**A hosted sandbox with outbound traffic restricted**

Some Claude Managed Agents jobs, such as editing uploaded Python files until their tests pass, never have to reach the network. For those, the container can run in Anthropic's hosted sandbox with arbitrary outbound traffic blocked. Both choices live in the environment, which is the container template: the hosted sandbox corresponds to `type: cloud` and the traffic restriction to `networking: limited`. A Python program sets them through the `config` argument of `client.beta.environments.create`.

```python
from anthropic import Anthropic

client = Anthropic()

env = client.beta.environments.create(
    name="offline-debug-env",
    config={
        "type": "cloud",
        "networking": {"type": "limited"},
    },
)
```